**My app has its Anthropic API key in the environment. How do I keep it away from the commands Claude requests through the bash tool?**

Unset the credentials when you launch the shell. With the Claude API's bash tool, your application owns the bash process, and commands can inherit credentials from its environment. The approach in Python is to start `/bin/bash` through `/usr/bin/env`, passing `-u` and a variable name for each value to remove. Cover three variables: `ANTHROPIC_API_KEY`, `ANTHROPIC_AUTH_TOKEN` and `ANTHROPIC_IDENTITY_TOKEN`.

```python
import subprocess

keys = ["ANTHROPIC_API_KEY", "ANTHROPIC_AUTH_TOKEN", "ANTHROPIC_IDENTITY_TOKEN"]
unset = [arg for key in keys for arg in ("-u", key)]
process = subprocess.Popen(
    ["/usr/bin/env", *unset, "/bin/bash"],
    stdin=subprocess.PIPE,
    stdout=subprocess.PIPE,
    stderr=subprocess.STDOUT,
    start_new_session=True,
    text=True,
)
```

Commands run in that session don't inherit those three variables.